An IT technician at a small architecture firm has created the agent, created the environment and filled in the key. Now she needs her server to start picking up work, and she wants to know what success looks like and whether she can close the window afterwards.

In the NVIDIA OpenShell sandbox quickstart for Claude Managed Agents (anthropics/claude-quickstarts), one script starts the sandbox side:

```sh
./start.sh
```

It does three jobs. It checks the OpenShell gateway, the local service that creates sandboxes. It builds the `shs-openshell` image. It starts the poller, `ant beta:worker poll`, which claims sessions from the self-hosted environment, a work queue. Healthy output ends with `polling env=env_...`.

The script is meant to be left running, so she keeps that terminal open and uses a second one to create sessions. When Claude Code drives the setup, the skill has it run `./start.sh` in the background with output in a readable file.